**I design public works in Italy. What does the capitolato skill in Claude's Plintify plugin actually cover?**

The `capitolato` skill of the Plintify plugin for Claude deals with the capitolato speciale d'appalto, the special tender specifications, written the way a designer (progettista) writes it. Plintify's marketplace listing names two pieces: the schema di contratto (contract schema) and the two-part capitolato of Allegato I.7, art. 32, of D.Lgs. 36/2023. The skill also covers each item of the elenco prezzi, the price list. Plintify as a whole is a plugin for Italian construction documentation.